Liam, a surveyor, spent an afternoon on his office workstation teaching Claude his report layout and adding a couple of extras. Out at a site the next day, he opens Claude on his field laptop and none of it is in the app.

Nothing is broken. In Claude Desktop on third-party (3P), user-added extensions are stored in the user's local data directory and apply only to that device. These extensions are the plugins, skills, and local MCP servers that a user adds in the app.

To have them on the laptop, Liam adds them there too, as long as his administrator hasn't restricted user extensions. If the whole team needs the same layout, the administrator can put the skill in a plugin and distribute it through a plugin marketplace or a directory on each device.